`unknown_error` and `program_error` are two `result.error.type` values that end a dynamic workflow run in Claude Managed Agents (beta) after it has started. `"unknown_error"` means the run went over one of the server's other workflow limits, those beyond the named ones for threads, lifetime and open runs. `"program_error"` means the workflow was found to break a rule for workflows that is not a limit. A `workflow_run.error` event precedes each ending. When the server refuses a workflow at the start, that event is sent and no run is created.